A telescope club's observation planner mirrors each agent run's settings in its own database. After an admin lifts a run's spending limit, the mirror still shows the old figure, because the sync code searches incoming events for some marker that says "removed".

Claude Managed Agents sends no such marker. A session budget, the hard spend ceiling set at creation, is removed by updating the session with:

```json
{"budget": null}
```

The resulting `session.updated` event shows the removal by carrying `budget: null`, with no separate flag. The sync code should read that null value as "no cap" and clear its stored limit.

The admin screen needs a warning as well: removal is one-way, and a removed budget can never be re-added to that session. An admin who only wants more room should change the cap instead. A session paused at its cap resumes automatically after either update.